`include_archived` is an optional boolean query parameter on List Dreams (`GET /v1/dreams`), a beta endpoint of the Claude API. It controls whether archived dreams appear in the results. The default value is `false`, so a request that omits the parameter gets no archived dreams back. Setting it to `true` adds them to the list.

```
GET /v1/dreams?include_archived=true
```